`multiSelect: true` is the AskUserQuestion setting that lets a user pick more than one option when a Claude Code slash command asks a question. The interactive-commands reference of the plugin-dev plugin's command-development skill (anthropics/claude-plugins-official) treats it as right when the user might want any combination, as below, and wrong when only one choice can apply, as with "Which database engine?", since only one database engine can be used.

```markdown
Question: "Which features do you want to enable?"
multiSelect: true
Options:
  - Logging
  - Metrics
  - Alerts
  - Backups
```